# Legacy Chat and Chat + Claude Code seats on Claude Enterprise

A seat is the assignment that lets one named person use Claude in an Enterprise organization. New Enterprise contracts use just one kind, the Enterprise seat, and it gives every member access to Claude Code. Some existing usage-based organizations were provisioned before that model arrived and have two legacy seat types, Chat and Chat + Claude Code, which are no longer available for new contracts. An organization can tell that it has these types when their names appear in **Organization settings > Members**.

The two types differ in one respect. A Chat seat covers Claude on the web, desktop and mobile apps. A Chat + Claude Code seat covers all of that and adds Claude Code. An organization may hold both at once, placing the members who need coding workflows on Chat + Claude Code and everyone else on Chat.

Assignments can change within the seats already allocated. An Admin or higher role goes to **Organization settings > Members**, finds the member, opens the dropdown under **Tier** and picks "Chat" or "Chat + Claude Code." Access follows the seat: moving to Chat removes Claude Code, and moving to Chat + Claude Code grants it.

For most organizations the two-type arrangement is temporary, because the plan moves to the single Enterprise seat model at the next contract renewal. HIPAA-ready Enterprise organizations are the exception. They are provisioned with separate Chat and Chat + Claude Code seat types and are not eligible for the single seat.